`/plugin install <git address>` is a terminal command added in Claude Code 2.1.337. Claude Code is Anthropic's agentic coding tool. The command takes a git address, typed or pasted, in one of three forms: a `git@` address, an `https://` address or an `owner/repo` address. It installs the plugin found there, and the plugin can be used right away.

```
/plugin install <git address>
```